**Q: Our org requires approval for one of our connector tools. My scheduled Claude Code task never asked me about it and seems to have gone on without it. Bug?**

That is expected behavior. If your organization set a connector tool to `ask`, a Claude Code cloud scheduled task (formerly a routine, in research preview) can run without that tool instead of waiting for your approval. Connectors are the claude.ai integrations that let a run read from and write to external services, so the work that depends on that tool may not get done.

If the task needs the tool, ask an Owner of your Claude organization to remove the `ask` restriction.